To learn when a colleague switches off the company's encryption key, the developer of a restaurant ordering assistant runs a timer that sends a throwaway Claude API request every few minutes and pages someone when it fails.

Organization webhooks (beta) on the Claude API can deliver this news as events. For a customer-managed encryption key (CMEK), meaning a key held in your own key management service, an organization with organization webhooks can get an event after someone disables the key or removes Anthropic's access to it. Another event comes when the key works again, which suits opening and closing an alert.

Some cases send no event, so silence doesn't prove the key is healthy. The assistant should still handle the 400 error with the code `cmek_key_disabled`, which Messages API requests return while their workspace's key is disabled.